`content.text` is where readable advice appears when `claude-opus-4-8` serves as the advisor model in the Claude Messages API advisor tool, a beta feature that lets an executor model consult an advisor model mid-generation. The block looks like this, with the advice shortened:

```json
{
  "type": "advisor_tool_result",
  "tool_use_id": "srvtoolu_abc123",
  "content": {
    "type": "advisor_result",
    "text": "..."
  }
}
```

Reading the text is fine, but altering it is not. The plaintext block goes back unmodified in later requests, the same rule that applies to the encrypted `advisor_redacted_result` variant.